**Claude Sonnet IDs on Claude Models on Google Cloud (Google managed)**

Claude Sonnet is listed in five versions on Claude Models on Google Cloud (Google managed), each with its own Agent Platform API model ID:

- Claude Sonnet 5.6: `claude-sonnet-5-6`
- Claude Sonnet 5.5: `claude-sonnet-5-5`
- Claude Sonnet 5: `claude-sonnet-5`
- Claude Sonnet 4.6: `claude-sonnet-4-6`
- Claude Sonnet 4, which is deprecated: `claude-sonnet-4@20250514`

An SDK takes the ID as the `model` value and moves it into the endpoint URL. A cURL request names the model in the URL and leaves `model` out of the body.